**I'm building a dashboard table from Claude's usage analytics. Two columns, input and output, should cover it, right?**

Two columns would hide the caching picture. Each row from `GET /v1/organizations/analytics/usage` in the Usage and Cost Analytics API splits tokens into five quantities:

- `uncached_input_tokens`
- `cache_read_input_tokens`
- `cache_creation.ephemeral_5m_input_tokens`
- `cache_creation.ephemeral_1h_input_tokens`
- `output_tokens`

Four of them are input: uncached input, cache reads, and the two cache creation counts. These five are exactly what cost levers such as prompt caching and output-token hygiene act on, so give each its own column. Comparing `cache_read_input_tokens` with `uncached_input_tokens` gives you the real cache hit rate, which a merged input column would erase.